Seeing `stop_reason: "refusal"` in a response from Claude Fable 5.2 puts the case under the heading of safeguard refusals. That differs from an agent that asks for unnecessary sign-off or sits on routine work, where Anthropic's prompting guidance is to keep caution from piling up. It also differs from the question of what people read after a long job. When users depend on a handoff or a final report from Claude Fable 5.2, the goal is to make reports easy to follow.